**Q: Inkbox gives the assistant a phone number. Can it ring someone up or pick up when someone calls?**

It can do neither, because voice is not part of the Inkbox connector. The plugin's Claude marketplace listing notes that it cannot place, answer or end calls, and that it generates no audio or synthetic speech. Calls are read-only in this connector. What the assistant can do is review the history and the text transcripts of calls that already took place. For active communication through Inkbox, the assistant uses written channels: email, SMS, iMessage, and WhatsApp when WhatsApp is enabled for your Inkbox identity.